Interest groups and working groups in the Model Context Protocol (MCP) project usually act in sequence. The interest group frames a problem, and a working group solves it. That working group may already exist, or it may be a new one that the interest group starts through the process for forming a group. If a Specification Enhancement Proposal (SEP) results, the working group sponsors it.